Two credentials can come back from `auth.claude.com` once a customer or a person has linked to your app. One is an access token for that link. The other is a refresh token, which accompanies `offline_access`. Claude Platform OAuth calls the recorded link a connection and refers to this pair as the connection's OAuth tokens. The service is a prerelease beta, so its endpoints, parameters, and behavior can change, and it might not be suitable for production use.